When an API provider, gateway, or proxy limits Claude Code's requests, the error ends by telling you where to look for service health. That pointer is the gateway host if you set a custom `ANTHROPIC_BASE_URL`, and it is the provider's own service status on Microsoft Foundry, Amazon Bedrock, or Google Cloud's Agent Platform. The form that points to Anthropic's status page is `API Error: Request rejected (429) · this may be a temporary capacity issue. If it persists, check https://status.claude.com.`